**Need one API plus package installs. What network config?**

*My Managed Agents agent calls `api.example.com` and installs dependencies. I'd rather not open the whole internet.*

Choose `limited` networking and list the host explicitly. In Claude Managed Agents (beta), this is the recommended way to cut the risks of `unrestricted` networking. Set the cloud environment's `networking` value to:

```json
{
  "type": "limited",
  "allowed_hosts": ["api.example.com"],
  "allow_package_managers": true
}
```

`allowed_hosts` opens `api.example.com` to the sandbox. Setting `allow_package_managers` to `true` adds the package manager hosts, a set of public package registries and code hosts that Anthropic maintains, such as `pypi.org`, `registry.npmjs.org` and `github.com`. The agent can then install packages without those registries appearing in your own list.